**Someone in a chat thread pasted an Anthropic role ARN for our KMS key policy. Can I just use that one?**

Don't take it from the chat. For Claude customer-managed encryption keys (CMEK) with AWS KMS, use only the role ARN that Anthropic publishes in its documentation, and never one that reached you by email or chat. The published IAM role is:

```text
arn:aws:iam::915198916910:role/anthropic-cmek-client-us
```

This role is the principal that your key policy grants access to. It appears in two statements, one allowing `kms:Encrypt` and `kms:Decrypt` under an organization ID condition and one allowing `kms:DescribeKey`.